A user profile, the Claude Platform record for one end customer, belongs to your whole organization. Its `uprof_` ID works on requests sent through any workspace in that organization, so you shouldn't create a user profile for a workspace. One exception applies: a workspace that has a different user profile attached. That attachment can't be replaced or removed by you.